**Anthropic's first responder for CI/CD failures**

When a CI/CD (continuous integration and delivery) failure occurs at Anthropic, the first responder is Claude, working through Slack. The product that Anthropic runs in production for this job is Claude Tag, the same one that customers on Team and Enterprise plans can add to their Slack channels. Teams weighing a similar use can read Anthropic's account of the arrangement in the post at `claude.com/blog/ai-ci-cd-on-call`.